**Three places to look when a Claude Tag API error points elsewhere**

Some failures in the Claude Tag API (beta, for Claude Enterprise organizations only) are explained by an object other than the one you were editing. Where you search depends on what you need to locate.

*The response itself.* Take a script that adds or updates a domain entry, one of the rules in a Bundle that allow or block hosts. If the Bundle already has an equivalent entry, the call ends with status `409` and code `domain_already_exists`, and the message reads "another Bundle Domain of the bundle has the same match and action". No search is required, because the response carries the other entry's ID:

```python
existing_id = body["error"]["details"]["domain_id"]
```

In this Python line, `body` is the parsed JSON of the error response.

*claude.ai, then the account team.* Other errors involve an entry that the API has no ability to modify. `domain_read_only` is one, and `credential_host_restricted` on a domain entry request is the other. Both send you along one route. Open claude.ai and change the entry there. If claude.ai doesn't list it, bring the matter to your Anthropic account team.

*The channel's settings and the Activity Feed.* Sometimes the open question is about configuration more than about one entry. "Where does this setting come from?" is answered by reading what applies in the channel through the API, which lists each setting with its origin. "What did that change affect?" is answered by the Claude Tag Activity Feed events, which show the settings that a change touched.